# One Turn, Many Requests: How Claude Thinks During a Tool Loop

Thinking lets Claude reason through a problem before it answers, and the Claude API returns it in `thinking` blocks. When tools are involved, an application may send several requests before the user sees an answer. All of those requests belong to a single assistant turn. A user message that carries tool results continues the turn already under way, and the turn closes only when Claude delivers its full response.

```text
User:      What's the weather in Paris?
Assistant: [thinking] [tool_use: get_weather]
User:      [tool_result: 20°C, sunny]
Assistant: [thinking] [text: It's 20°C and sunny in Paris.]
```

This exchange takes two requests and counts as one turn. It shows two `thinking` blocks, but either one can be missing, because Claude determines the need for thinking again on each request.

Reasoning is unevenly spread across the turn. The first request after user input typically holds most of it. A later request that only processes tool results can skip thinking at any effort level, and `xhigh` and `max` are no exception.

The thinking type decides where reasoning can occur. On every model that has adaptive thinking, Claude thinks before the first call when the request calls for it, and after a tool result when that result calls for it. Extended thinking, which is deprecated, follows a different pattern: thinking always precedes the first call, and it follows a tool result only with a beta. Code that parses a tool loop should therefore treat a `thinking` block after a tool result as optional.